**One `wag` credential came through our rollback with a different scope than the record I saved. The older self-hosted Claude Managed Agents release does have grants. How do I repair it?**

Set `agent_identity.wag`, then replace each missing or changed credential by the steps for giving an agent access under workload authorization grants (beta). The request that adds one looks like this with the `ant` CLI:

```bash
ant beta:vaults:credentials create \
  --vault-id vlt_011CZkZDLs7fYzm3hXhGLUvx \
  --display-name Tickets \
  --beta managed-agents-2026-04-01,self-hosted-2026-12-01 \
  --auth '{type: wag, mcp_server_url: "https://mcp.example.com/tickets", scope: "tickets:read"}'
```

Use the `--auth` flag, since some `ant` releases silently drop `scope` from standard input, and confirm that the response contains the scope you sent. Finish this work before you return the removed hosts to the `mcp` lists and `CMA_MCP__ALLOWED_HOSTNAMES`. After a restore, repeat post-backup deletions and access stops before that as well.